**Q: We run Claude Desktop through our own cloud provider. My team keeps asking when the phone app, voice mode and sharing will show up. Is there a timeline?**

Don't plan around them arriving. In Claude Desktop on third-party (3P), several Claude Enterprise features are absent as enduring differences: mobile and claude.ai web-based access, sessions in Anthropic's cloud, sharing between users, voice mode and Claude Tag. Anthropic doesn't have the technical ability to bring these to 3P, because of its local and third-party architecture. Claude Security is a partial case: Claude Enterprise includes it, while on 3P you get it only as a plugin in the Code tab. A team that needs the phone app, voice mode or sharing will find those in Claude Enterprise.